Learning to define tools, resources and prompts with MCP (the Model Context Protocol), and then to implement a client that accesses resources and uses prompts, is the subject of one part of a Claude Academy course. That part opens with an introduction to MCP and its clients, sets up a project, devotes a lesson to the server inspector, and finishes with a review and a quiz. It is the Model Context Protocol module in "Claude with Amazon Bedrock".